**Pay-as-you-go charges while logged in to Claude Code**

API pay-as-you-go charges can appear for Claude Code work even though the user logged in with a claude.ai subscription. They can likewise land on one API account while the login belongs to a different Console account. In both situations the explanation is an API key present in the environment, because Claude Code bills the account that owns such a key regardless of the login. The variable that carries the key is `ANTHROPIC_API_KEY`.